One string says which version of the tool is wanted, and another says what the tool is called. A Messages API request that lets Claude view and modify text files needs both. The version string belongs in the `type` field and reads `text_editor_20250728`. The `name` field takes `str_replace_based_edit_tool`, which is the name of the text editor tool. A Python `tools` argument with the two values in place:

```python
tools=[
    {"type": "text_editor_20250728", "name": "str_replace_based_edit_tool"}
]
```